Summarizing a conversation on request is possible with Claude on Amazon Bedrock's `bedrock-runtime` endpoint, provided that the model supports it and the request uses the InvokeModel API instead of Converse. The feature is in beta and is named compaction on demand. A second beta shares the InvokeModel route on this endpoint: Resumable Messages.